An operations engineer at a logistics firm is moving a Zoom event listener from her laptop to production, where it will run for weeks across several worker processes. It worked in a ten-minute test, and she wants to know what else a long-running connection needs.

The fourth check in the Zoom plugin's WebSockets runbook, part of a partner-built plugin for Claude, covers runtime reliability with three recommendations. The client should implement reconnect with backoff, waiting between attempts after a drop. It should handle heartbeat or ping-pong messages, which are keep-alive exchanges on the connection, along with connection lifecycle events. And if multiple workers run, the design should prevent duplicate consumers, meaning more than one process reading the same stream.

The last point applies to her deployment because it uses several workers; the runbook attaches it to that condition.